**A Claude summary described a dispute accurately but referred to the wrong statute. Which evaluation criterion does that fail?**

That is a failure of legal precision. For Claude's legal summaries, legal precision means that terminology and references to statutes, case law or regulations are correct and aligned with legal standards. A wrong statute reference misses that standard, and so would a misused legal term. Factual correctness is a separate criterion: it asks whether the summary accurately represents the facts, legal concepts and key points in the document. Your summary's accurate account of the dispute counts toward factual correctness. Assessing the two criteria separately shows you which kind of error occurred.